The Haiku family on the Claude API contains two current models, and both are Active.

| Model | Alias (the ID to use) | Full ID | Context | Max output |
|---|---|---|---|---|
| Claude Haiku 5.5 | `claude-haiku-5-5` | none listed | 1M | 128K |
| Claude Haiku 4.5 | `claude-haiku-4-5` | `claude-haiku-4-5-20251001` | 200K | 64K |

Context is the input limit and max output is the limit on generated tokens. The dated full ID exists for Claude Haiku 4.5 alone, so no date should be added to `claude-haiku-5-5`.